Owners who want help getting started with Claude for Small Business were offered three kinds of training in Anthropic's fall schedule. Fourteen integration partners were hosting free webinars on their connectors. Over 750 community workshops were to be run by more than 150 organizations that Anthropic had trained and designated Approved Claude SMB Trainers. Free workshops in 10 US cities made up the third option, marking the fall return of the Claude SMB Tour.